Olu is a solo founder with two days before launch and far more code than he can check. He needs to decide where his limited time should go and what he can leave alone.

The testing-strategy skill in Anthropic's Engineering plugin draws that line with two lists. It says to focus on business-critical paths, error handling, edge cases, security boundaries and data integrity. It says to skip trivial getters/setters, framework code and one-off scripts. The split fits the skill's goal of balancing coverage, speed and maintenance. For Olu, the checkout flow is a business-critical path and a declined card is an error-handling case, so both belong in the plan. The script that he ran once to import old records does not, and neither do the web framework's own code or simple methods that only read or set a field.